# Questions about imperfect bootstrap responses in Claude Desktop

Claude Desktop can load per-user configuration from a bootstrap server, an HTTPS endpoint that an organization hosts. These answers explain how the app reacts when that exchange goes wrong.

**What happens if the server sends a value of the wrong type?**
The value is invalid, and the app can put a restrictive value in its place. An invalid `isLocalDevMcpEnabled`, for instance, is handled as `false`.

**Are `null` and `""` invalid?**
No. Both leave the key unset.

**How can I predict the outcome for a particular key?**
Look up the key in the response schema and read its `x-whenUnreadable` annotation:

* `{"applies": <value>}` gives the value that the app uses instead.
* `{"unusable": true}` means that the key counts as set but cannot be used. An invalid `managedMcpServers` list is an example, and the tools of plugins' servers stay blocked.
* A missing annotation means that the key is treated as unset.

**What if the response includes a key that is newer than the installed app?**
A version released before the key became available ignores it. Returning keys before the fleet has upgraded is safe.

**What if the app cannot re-fetch the response at all?**
It retries while keeping the last good response from the current session. Only a session that has never had a usable response puts the app in the degraded state.